**Our agent started behaving differently last week, and I'd like to find out when its config was edited. Where do I look?**

List the agent's versions. Claude Managed Agents (beta) generates a new version each time an update changes the configuration, and you can fetch the full history. With the Python SDK:

```python
for version in client.beta.agents.versions.list(agent.id):
    print(f"Version {version.version}: {version.updated_at.isoformat()}")
```

`version.version` gives the version number, and `version.updated_at.isoformat()` gives its timestamp as a string, so you can match the dates against when the behavior shifted. Results are paginated, and the SDK can fetch every page for you. Updates that changed nothing won't show up, because they create no version.